**At which point during risk detection setup do I pick the agents to skip? Self-hosted Claude Managed Agents, and I don't want our scratch agents reviewed.**

That choice is the middle step of three, all in the console on your server:

1. Select **Risk detection** and click **Turn on risk detection**.
2. Uncheck the agents that you want left out, such as your scratch agents.
3. Click **Turn on for all agents**.

Get the checkboxes right before step 3, because the first check starts immediately. It sends the content of recent sessions to your inference provider, and those calls are billed to you. You can change the selection later through **More actions** (⋯) and then **Select agents**.